**We think some suspect parts may have shipped, but nobody has confirmed it. My understanding is that claude-for-manufacturing keeps that question open in the customer paperwork. True?**

True. In the NCR (nonconformance report) contract of the claude-for-manufacturing plugin in anthropics/claude-plugins-official, an escape means parts at or past a customer. The field `escape_possible` is true when `escape_occurred` is false only because a customer location is unchecked and the evidence makes shipment plausible.

Given `escape_possible` true, the `root-cause-capa` skill carries two things forward: the conditional customer notification, a draft which says it goes only if parts are found to have shipped, and the shipment check named in `verify_shipment_action`. No customer-facing pack treats the escape as ruled out.